Inference hooks request headers come in three groups. The fixed set appears on every request Anthropic sends to a Claude Enterprise organization's AI security server:

```
Content-Type: application/json
User-Agent: anthropic-dlp/1
Accept-Encoding: identity
```

The second group is whatever custom request headers the administrator configured. The third is the `webhook-*` signature headers, which are present once the organization has a signing secret.